**Reply to a colleague who wants a fresh start for Claude in a team channel**

Hi Dana,

You asked whether we should remove the support team's Slack channel from Claude Tag to undo the settings experiments from last month. The answer depends on how much you want to lose, because Claude Tag has three separate operations.

A channel reset clears the settings and keeps the channel's sessions and memory. From your description, this is the one that fits. Changing the channel's settings to turn Claude off is for keeping Claude out, which you don't want. Removal is the widest option: settings, sessions, and memory are all deleted, with no undo.

Removal would also take the channel's routines, which are its scheduled tasks, so the team's Monday summary would go. Artifacts published from the channel are deleted too. Some can remain, namely those that a person now owns and those published before the channel got its current ID, but I wouldn't plan around that.

If you do want a blank slate, here is what follows a removal. Our workspace has Claude on, and the channel would inherit that. The first mention of Claude sets the channel up again under a new ID, without settings of its own and without any of the deleted memory. Requests that use the old ID return `404`.

Either route works for the removal itself. An organization owner can do it in claude.ai, or I can make the identical removal through the Claude Tag API. That API is a beta, with the header `experimental-claude-tag-2026-10-21`, and it is available to us because we are a Claude Enterprise organization.

Tell me whether the sessions and memory should survive, and I'll go ahead.